**Structured outputs and `enum` as a prefill substitute**

Structured outputs are the Claude API feature that makes a response follow a schema. They take over from a prefill (a final `assistant` message that Claude continues) when its purpose was schema-following JSON. In that case, `messages` ends with a `user` message. Putting an `enum` in the schema goes further and limits a value to a fixed list of options. One exception applies: on Claude 5.5 and earlier models, the `enum` limit doesn't extend to capitalization.